**Drift reports that flag how Claude participates**

A nightly job compares each Slack channel's Claude Tag settings with the values it last wrote and finds one field changed, although it sent no update. A human choice can explain this: whichever mode someone picks in Slack or claude.ai overwrites what the API stored, and Claude Tag read-only mode doesn't block it. The field is `reply_mode`, which the Claude Tag API (beta, Claude Enterprise organizations only) shares with people in this way. A job that needs the current mode should read it again.